x86_64, also written amd64, is the processor architecture of cloud sandboxes in Claude Managed Agents (beta). These sandboxes are the isolated Linux containers that Anthropic runs for `cloud` environments, and their operating system is Ubuntu 24.04 LTS. Neither value describes a self-hosted sandbox. Such a sandbox lives on the developer's infrastructure and has whatever the worker there supplies.